**Q: I listed my validator hook before my logger hook in the Claude Agent SDK, so the logger can rely on the validator having finished, right?**

It can't. When an event fires in the Claude Agent SDK, all the hooks that match it run in parallel, and they can finish in any order. Hooks are the callbacks you register for events such as `PreToolUse`, which fires before a tool call. Their position in your list doesn't make them a sequence, so your logger may complete before the validator does.

Write each hook to act independently. A logger should record what it needs from its own input, and a validator should reach its decision without waiting for another hook's result.